**Getting a PDF off the disk and into a request**

Lena, a graduate student in planetary science, has an article saved as `earth.pdf` and wants Claude to summarize it from her Python notebook. She opened the file the way she opens text files and is now unsure what to put in the request.

For the Claude API, a PDF can be sent as a base64 string, a text encoding of the file's raw bytes. Three steps produce it. Open the file in binary mode with `"rb"`, encode the bytes with `base64.standard_b64encode`, and call `.decode("utf-8")` to turn the result into a string.

```python
import base64

with open("earth.pdf", "rb") as f:
    file_bytes = base64.standard_b64encode(f.read()).decode("utf-8")
```

Lena then uses `file_bytes` as the `"data"` value in the `"source"` of a content block whose type is `"document"` and whose media type is `"application/pdf"`.